**Briefing: The On-Demand Webinar "How finance teams use Claude Cowork"**

*Publisher and format.* Anthropic offers this webinar on demand.

*Speakers.* Two Anthropic staff members are featured. Lisa To is Head of Finance Systems and Transformation Office, and Tim Ross is Finance AI Product Lead.

*Subject.* The session covers how Claude Cowork is being used by FP&A (financial planning and analysis) teams and by controllership teams, the groups led by a company's Controller. Their use spans forecasting, variance, the close (finalizing the books for a period) and consolidations (combining the financials of several entities). One of the listed topics is how Anthropic's own finance team uses Cowork.

*Demonstration.* Viewers see Claude Cowork applied hands-on to finance artifacts. It works through updates to a rolling forecast, commentary on variances, a flux analysis of period-to-period changes, and the assembly of a board packet.

*Rollout topics.* Beyond the demo, Anthropic says the webinar gives practical answers for companies bringing Cowork in. Three subjects are named directly: data handling, controls and audit trail. It also takes up the rollout questions that, in Anthropic's words, "your IT team and Controller are going to raise."

*How the parts fit together.* The demo deals with what Claude Cowork does on concrete finance deliverables, while the rollout portion deals with what it looks like to deploy the product. A finance team evaluating Cowork can find the product shown on four named artifacts and the questions of IT and the Controller addressed in the same session.